**Checking a resolved dependency version with `claude plugin list`**

`claude plugin list`, run in the shell, confirms which version a Claude Code plugin dependency constraint resolved to. A constraint is a semantic-version range, such as `~2.1.0`, that one plugin declares for another plugin it relies on.

```bash
claude plugin list
```

A dependency that was resolved from a git tag appears with its version followed by a commit suffix of 12 characters, for example `2.1.0-8713c5b11005`.